**Design note: routing a conversation between Claude models without losing thinking blocks**

An agent that switches models mid-conversation sends earlier thinking blocks, the content blocks holding a model's reasoning, to a model that did not write them. Whether they remain usable depends on the pair.

*Blocks from Claude Fable 5.1.* This release bound thinking blocks to the producing model. Apart from itself, only Claude Mythos 5.1, Claude Fable 5.2 and Claude Mythos 5.2 can read them. Any other model, Claude Fable 5 for example, drops them.

*Blocks from Claude Fable 5.2.* Nothing released earlier reads them, not even Claude Fable 5.1. They are also tied to an account: they function only in the one that produced them or in a linked one.

*Blocks sent into Claude Fable 5.2.* It reads the thinking of earlier models on the Claude API and, where offered, Google Cloud Vertex AI.

These rules make routing asymmetric. Escalating from `claude-fable-5-1` to `claude-fable-5-2` on the Claude API keeps prior reasoning readable. Falling back in the opposite direction does not. Fallback can look attractive for capacity, since Claude Fable 5.2 has a separate rate limit from the pool shared by Claude Fable 5.1 and Claude Fable 5, and neither Claude Fable 5.2 nor Claude Fable 5.1 has Priority Tier. A router that uses the second pool avoids the loss by choosing the model at the start of a conversation.

Model pairing is also restricted in the advisor tool, where an executor model consults an advisor model. When the executor is Claude Fable 5.2, the advisor must be `claude-fable-5-2` or `claude-mythos-5-2`.